**Removing outdated information that Claude kept about a Slack channel**

If a project was renamed and Claude still holds the old name, a broad request like "clean up your memory" leaves Claude Tag to guess which items are stale. A specific request avoids the guesswork: `@Claude that's outdated — forget the entry about the old project name.` identifies exactly what to drop. Since the choice of what gets saved belongs to Claude, a user may need to see the entries first, and `@Claude what do you remember about this channel?` displays the contents of channel memory.